**Q: I use `inference_geo` on the first-party Claude API. We're porting to Amazon Bedrock. Do I keep it to control where inference runs?**

No. On Amazon Bedrock, `inference_geo` is not applicable. The region where inference happens is determined by the endpoint URL or the inference profile, so that is where you make the choice. The same holds for Claude Models on Google Cloud (Google managed).

Similar product names cause confusion here. Claude Platform on AWS is different from Amazon Bedrock in this respect, and it does support `inference_geo`. Likewise, Claude Models on Google Cloud (Anthropic managed) supports the parameter, while the Google managed version relies on the endpoint URL or inference profile. Confirm which offering you are on before you port the setting.